Amazon Bedrock takes API version `2026-10-21` only when the model is Claude 4.7 or later. That is the version sent by releases 1.0.0 and later of Anthropic's PHP SDK, so those releases don't suit a Bedrock application on a model older than Claude 4.7. Such an application keeps the `anthropic-ai/sdk` package on 0.x through a Composer constraint:

```bash
composer require "anthropic-ai/sdk:^0.61"
```